The `Restricted Agent` request body shows a complete tool-limited agent definition for Claude Managed Agents (beta header `managed-agents-2026-04-01`). It is sent to `POST /v1/agents`:

```json
{
  "name": "Restricted Agent",
  "model": "claude-opus-5-6",
  "tools": [
    {
      "type": "agent_toolset_20260401",
      "default_config": { "enabled": true, "permission_policy": { "type": "auto" } },
      "configs": [
        { "name": "bash", "enabled": false },
        { "name": "web_fetch", "enabled": false },
        { "name": "web_search", "enabled": false }
      ]
    }
  ]
}
```

The toolset is enabled by default, and `bash`, `web_fetch` and `web_search` are off. Because the policy is `auto`, calls can pause for approval; unattended runs should answer `deny`, and no run should answer `allow` to every paused call.